Each limit's `source` object, in workspace responses from Claude's Rate Limits API (part of the Admin API), records where the value comes from. `{"type": "workspace"}` marks an override stored on the workspace. `{"type": "organization"}` marks a value inherited from the organization, and in that case `value` and `org_limit` (the organization-level figure for the same limiter) are equal. Inherited limits appear when the workspace list request uses `include_inherited=true`, as in this limit:

```json
{
  "type": "output_tokens_per_minute",
  "value": 800000,
  "org_limit": 800000,
  "source": { "type": "organization" }
}
```